A platform team at a retailer wants to freeze 200 organization-owned Plugins on their current builds before the holiday season. The developer's first draft sends all the requests at once, while another team's job is uploading new builds.

The call in question is the Update Plugin endpoint of the Claude Plugins API, `POST /v1/organizations/plugins/{plugin_id}`, which sets and pins the version served to members. Its rate limit is 60 requests per minute per organization. That allowance is shared by all Plugins API requests that create, change, or delete something, so the other team's uploads count against the same 60. The script should spread its 200 calls over several minutes and leave room for other writes.

The team should also be certain about the freeze, because pinning cannot currently be undone. The API is limited to Claude Enterprise organizations without HIPAA readiness enabled.